An MCP (Model Context Protocol, version 2026-07-28) client requesting completions for an argument of a prompt named `code_review` points at that prompt with the small object below. The `"ref/prompt"` value marks it as a `PromptReference`. The alternative allowed in the same position is a `ResourceTemplateReference`. Whichever of the two is used, it goes in the required `ref` parameter of the `completion/complete` request.

```json
{"type": "ref/prompt", "name": "code_review"}
```